**Q: I took our plugin out of `marketplace.json` to purge its old versions from our Claude organization, but nothing got deleted. It's the only plugin in that repo, if that matters.**

That's the cause. When a synced plugin is the only one in its marketplace, removing its entry deletes nothing. In your Team or Enterprise organization, do this instead:

1. In **Organization settings**, go to **Marketplaces** and open the marketplace's menu.
2. Use the delete option, such as **Delete source**.
3. Connect the fixed repository.
4. Set the plugin's availability again.

**Delete source** permanently deletes every plugin in a marketplace for every member, so confirm that this plugin is the only one there. If you're purging a password or key, change it first.